`MeetingRecordingCtrlEventListener` is the example class built in Step 1 of the Windows local recording guide in the partner-built Zoom plugin (anthropics/knowledge-work-plugins). It is a recording event listener for the Zoom Meeting SDK: it inherits from `ZOOMSDK::IMeetingRecordingCtrlEvent` and overrides that interface's virtual callbacks. The overrides include the cloud recording and smart recording callbacks, and the example leaves some bodies empty apart from a comment. An abridged declaration:

```cpp
class MeetingRecordingCtrlEventListener 
    : public ZOOMSDK::IMeetingRecordingCtrlEvent {
public:
    virtual void onRecordingStatus(ZOOMSDK::RecordingStatus status) override;
    virtual void onCloudRecordingStatus(ZOOMSDK::RecordingStatus status) override;
};
```